Does every field of a Claude API request have to stay fixed for earlier reasoning to remain valid on Claude Sonnet 5.5? No. The conversation check of preserved thinking covers the system prompt, the tools and the messages, so parameters outside `system`, `tools` and `messages` may differ from one request to the next. One kind of marker is exempt as well: adding, moving or removing `cache_control` is not an edit. `prefix_diff.py`, the Python script for diffing captured requests, follows the API and ignores both.